**Q: We sign in to Claude for M365 with Claude accounts. What ends up in the error reports?**

With a Claude account sign-in, the add-in sends error reports to Sentry. Each report carries the user's account ID, the type of error, the place in the add-in's code where it occurred, the name of the tool that failed, and further failure details such as IDs and counts.

A report also lists the hosts the add-in contacted, and a connector's host can be among them, along with the add-in pages the user visited before the error. The browser's user agent string goes in whole, so the report names the operating system and usually the browser and its version. Third-party platform deployments have their own rules for what reports contain.